# Questions and Answers: History, Activity and Credentials in the Voltn Connector

These answers concern the connector that links Claude to Voltn, a file sharing and collaboration platform, and they follow its listing in the Claude marketplace.

**Which documents can Claude read in Voltn?**
Word, PDF and text documents can be read and summarized through the connector.

**Is reading limited to the current version of a file?**
No. Earlier versions can be read and summarized too, and a user can view version history. One of the listed tools is `list_versions`.

**Can a user tell whether a shared file was opened?**
Yes. The connector shows who viewed a share and who downloaded it.

**What else can be tracked?**
The full activity of a file or of a folder is visible. The tool list has one entry named for each: `file_activity` and `folder_activity`.

**Is a link fixed once it has been issued?**
It is not. A user can extend a link or revoke it at any time.

**Which tools are named for organizing content?**
The listing includes `create_folder`, `create_upload_link`, `copy`, `move` and `rename`.

**Does Claude see the credential used to reach these files?**
According to the listing, it does not. The Voltn access token, which is the credential for access to Voltn, stays on the server and is never exposed to the AI.